A warehouse automation agent has a tool that bulk-deletes inventory records, and the team retires it after a near miss. Their sessions stay pinned to the prompt and tools they last used, so long-running ones still have the dangerous tool.

Pinning is the normal practice on Claude API models with preserved thinking, such as Claude Sonnet 5.5, since edits to `tools` or the top-level `system` can invalidate existing thinking blocks. A safety change should still reach running conversations, delivered by appending.

To withdraw the tool, append a system message holding a `tool_removal` block, sent with the beta header for your case. To change an instruction, append a system message after the newest user message:

```json
{ "role": "system", "content": "Ask before changing any stock count." }
```

Both need a model that accepts system messages. A system message doesn't guarantee compliance, so enforce the limit in your tool code too.